When someone asks Claude for a deck, a document or a dashboard, the result appears next to the conversation, where it can be edited, revisited and shared by link. The same holds for designs, animations and small interactive tools. Anthropic's word for any such thing that Claude makes for a user is an artifact.